Token counting on Claude Platform reports exactly how many tokens a text contains, tokens being the smallest units a language model processes. It should be run with the same model that the application will use. The choice of model matters because the characters represented by a token depend on the model: Claude 4.7 and later models and Claude Mythos Preview produce approximately 30 percent more tokens for the same text than earlier models.